`researcher`, `verifier` and `procedure_runner` are the three pre-built sub-agents with tool requirements in the breakouts of Anthropic's Python Agent SDK workshop (`anthropics/agent-sdk-workshop`). `researcher` needs at minimum the `knowledge` tool category, `verifier` needs `knowledge`, and `procedure_runner` needs `ops`. The others, `summarizer`, `classifier` and `writer`, need no category. A sub-agent enabled without its required categories still runs but has nothing to work with, and the runner prints a warning when it detects the mismatch. This `config.py` meets all three requirements:

```python
TOOL_CATEGORIES = ["knowledge", "ops"]
SUBAGENTS = ["researcher", "verifier", "procedure_runner"]
```